A game studio's build engineer keeps a local copy of a lore document that is also stored remotely. He wants to tell whether his copy is stale, and he doubts that a hash computed on his machine would match the server's.

For identical bytes it will match. The Anthropic Terraform provider (public beta) exposes a memory, a text document in a memory store, through the `anthropic_beta_bedrock_memory` data source. Its read-only `content_sha256` attribute is the lowercase hex SHA-256 digest of the UTF-8 `content` bytes, 64 characters long. The server applies no normalization, so a client can compute the same hash locally. He hashes the UTF-8 bytes of his file with SHA-256, writes the result as lowercase hex and compares it with the attribute. A locally computed hash also serves as the value for a `content_sha256` precondition on update.